Can unlabelled spend reach zero if the label is compulsory? The controller of a catering-equipment wholesaler assumes so, and asks a developer to fail the nightly Claude cost job whenever any spend lacks a branch code.

That check would fail on normal data. In a Usage and Cost Analytics API report grouped by `tags.claude_apps[<key>]` (chat and session tags; beta header `analytics-usage-cost-2026-08-24`), rows with a `null` value are expected even if the tag is required. Incognito chats are one reason. Those rows hold usage from any chat or session that had no value for the tag, and every incognito chat falls in that group.

The job should accept the `null` rows, show them as their own "no branch code" line, and include them when adding rows up to compare with the organization's total.